Which entry wins? A developer on a concert-venue staffing app has both a full hostname and a short name in her forwarding table, and each could describe the same incoming request. She also wonders whether `?venue=north` survives the trip to her server.

The MCP tunnel proxy (MCP tunnels on Claude Platform, research preview) looks up the incoming hostname in `routes` in two steps. It tries an exact match first. It then strips the `tunnel_domain` suffix and matches the remaining subdomain.

```yaml
tunnel_domain: tunnel.example.com
routes:
  shifts.tunnel.example.com: http://10.3.0.7:8080
  shifts: http://10.3.0.8:8080
```

A request for `shifts.tunnel.example.com` goes to `10.3.0.7`, because the exact match comes first. Only the hostname takes part in matching. The request path and query string are forwarded to the upstream MCP server unchanged, so `?venue=north` arrives as sent.